Whether a Claude Enterprise user management request needs a beta header depends on what it targets. Listing members or sending an invite through the Admin API requires none. Managing a group or reading custom roles does require one, according to Anthropic's July 14, 2026 announcement of the beta. The header name is `anthropic-beta`, and its value is `ce-user-management-2026-07-13`:

```
anthropic-beta: ce-user-management-2026-07-13
```